Before each conference, Marek assembles short career summaries of the speakers by hand. He looks up each name, copies details from several sites and pastes them into a Word file. He wants to see a working example of an agent that searches the web and then produces a finished document.

The Resume Generator demo in Anthropic's Claude Agent SDK demos repository does both steps. Given a person's name, it web-searches sources such as LinkedIn, GitHub and news, assembles the findings, and generates a one-page resume as a `.docx` file.

To try it, Marek clones anthropics/claude-agent-sdk-demos, goes to the Resume Generator's own directory and follows the README there for setup and usage. It is a demonstration intended for local development only, so it should not be deployed to production or used at scale.